Work on Postman environments through Claude maps to five named tools. Two of them retrieve: `getEnvironment` for one environment and `getAllEnvironments` for all of them, as their names indicate. The other three are `createEnvironment`, `updateEnvironment` and `deleteEnvironment`. This set of five environment tools is part of the Postman connector listed in the Claude marketplace.